Claude Cowork cloud tasks that have already been started can keep running after the user closes their laptop. Claude still depends on Claude Desktop to reach things on the computer, however. If the desktop app is closed, the task continues to run, but it can't reach the user's local files, because a cloud session gets to those only while the app is open.